Limiting a coordinator's subagents to the ones on its roster calls for the narrower of two switches on the `multiagent_20261001` type in Claude Managed Agents (beta). The wide one, `subagents: {"type": "disabled"}`, removes self-defined subagents but takes the roster of listed agents with it. The narrow one leaves the roster working and blocks only subagents the coordinator would define on its own: set `subagents.inline_agents` to `{"type": "disabled"}`. If dynamic workflows are enabled, `workflows` needs the matching change too.